**Shipping rates that silently vanish**

A TypeScript storefront asks Claude to read a courier's price sheet and return a cost per country. The Zod schema models the prices with `z.record()`. Every call succeeds, nothing is logged, and the rates table stays blank.

The cause is how the SDKs translate dictionary fields for structured outputs, the feature that holds Claude's response to a JSON schema. A `z.record()` field, like `dict[str, float]` in Python, is sent as an object with no keys. It therefore comes back as `{}` with no error.

If the countries are known in advance, the developer can list them as named keys. If they vary, an array of `{key, value}` items works:

```json
{
  "type": "array",
  "items": {
    "type": "object",
    "properties": {
      "key": {"type": "string"},
      "value": {"type": "number"}
    },
    "additionalProperties": false
  }
}
```